`client.messages.create` in the Claude Python SDK can take pre-fetched and tool-returned `search_result` blocks together. Pass the custom search tool in `tools` and send three messages: user, assistant `tool_use`, user `tool_result`. The `tool_use_id` matches the `tool_use` block's `id`, and both results enable citations.

```python
client = Anthropic()

tool = {
    "name": "search_knowledge_base",
    "description": "Search the company knowledge base for information",
    "input_schema": {
        "type": "object",
        "properties": {"query": {"type": "string"}},
        "required": ["query"],
    },
}

response = client.messages.create(
    model="claude-opus-5-6",
    max_tokens=1024,
    tools=[tool],
    messages=[
        {"role": "user", "content": [
            {"type": "search_result",
             "source": "https://docs.company.com/overview",
             "title": "Product Overview",
             "content": [{"type": "text", "text": "Acme Dashboard is a monitoring tool for distributed systems."}],
             "citations": {"enabled": True}},
            {"type": "text", "text": "What does Acme Dashboard do, and what plans is it available on?"},
        ]},
        {"role": "assistant", "content": [
            {"type": "tool_use", "id": "toolu_01A09q90qw90lq917835lq9",
             "name": "search_knowledge_base",
             "input": {"query": "Acme Dashboard pricing plans"}},
        ]},
        {"role": "user", "content": [
            {"type": "tool_result", "tool_use_id": "toolu_01A09q90qw90lq917835lq9",
             "content": [
                 {"type": "search_result",
                  "source": "https://docs.company.com/pricing",
                  "title": "Pricing Plans",
                  "content": [{"type": "text", "text": "Acme Dashboard is available on the Starter and Enterprise plans."}],
                  "citations": {"enabled": True}},
             ]},
        ]},
    ],
)
```